A sequence alignment job finishes at an awkward moment for a biology lab's assistant, which runs on `claude-opus-5-6`. The latest Claude Messages API response stopped with `stop_reason` `pause_turn` and holds a `server_tool_use` block that has no result yet. The developer wants to hand over the alignment output right now.

The job is an async tool call: the application first answered it with a `tool_result` whose `status` is `"running"`, and the outcome follows as a late result. With a paused response that has an unfinished server tool or MCP connector call, the application sends the response back and adds no `user` message after it. The late result waits until after the next response that isn't paused.

The API would accept the late result alongside the paused response. However, `claude-opus-5-6` might then treat it as text in the other tool's output, tell the user, and wait.